Halfway through a database migration project, Tobias notices that one of the three Claude Code helpers working in parallel has gone quiet, while the other two keep producing changes.

His helpers are teammates in a Claude Code agent team, an experimental feature enabled with `CLAUDE_CODE_EXPERIMENTAL_AGENT_TEAMS=1`, in which a lead session coordinates other Claude Code instances. Teammates may stop after encountering errors, so the first step is to read the quiet teammate's output. How he does that depends on the display mode:

* **In-process mode** (the default): select the teammate in the agent panel below the prompt input and press Enter.
* **Split-pane mode** (requires tmux or iTerm2): switch to that teammate's pane.

Once Tobias has seen the error, he has two ways forward. He can give the teammate additional instructions directly, without going through the lead, or he can spawn a replacement teammate to continue the work.